Ingrid is tidying her Claude Code setup and tries to switch off a plugin she never uses directly. The command refuses. She used to track which plugins relied on which in a text file, and assumes something is broken.

The refusal is plugin dependency enforcement, added in Claude Code 2.1.143 (May 15, 2026). From that release, `claude plugin disable` refused when another enabled plugin depended on the target, and it gave a copy-pasteable disable-chain hint. If Ingrid really wants the plugin off, she can copy that hint and use it.

Enabling worked in the other direction. `claude plugin enable` force-enabled transitive dependencies, meaning the plugins that the target depends on and the ones those depend on in turn. When Ingrid enables one plugin, she should expect that others it needs may be switched on with it.